**Timeline: ten minutes of a federated token during a network fault**

Follow one pod that uses the Anthropic SDK with Workload Identity Federation. The SDK reads a Kubernetes projected service-account token from `ANTHROPIC_IDENTITY_TOKEN_FILE` and exchanges it for an Anthropic access token. The federation rule sets `token_lifetime_seconds` to 600 in place of the 3,600-second default.

**0 s.** The first exchange succeeds. The JWT has 1,800 seconds left. The minted lifetime is whichever is smaller, the rule's value (600) or double the JWT's remaining life (3,600), with a floor of 60 seconds. The token lasts 600 seconds. Had the doubled figure been the smaller one, no increase to the rule could have stretched the token beyond it.

**480 s, advisory refresh.** At 120 seconds before expiry, the SDK attempts a new exchange, but the token endpoint is unreachable. Requests carry on, because the SDK keeps serving the cached token, which is still valid for roughly 90 more seconds.

**570 s, mandatory refresh.** At 30 seconds before expiry, the cached token is too close to its end to be safe, so any failed exchange now results in an error. Three outcomes are possible:

- The endpoint is still unreachable. The exchange fails and an error results.
- The endpoint is back and the file holds a rotated token. The SDK rereads the file on every exchange, so it finds the new token without help from the application.
- The endpoint is back, but the file still holds the JWT exchanged at 0 s, and that JWT carries a `jti` claim. By default it cannot be exchanged twice, and the Claude Console's authentication history page (`platform.claude.com/keys/workload-identity?tab=history`) shows the reason `jti_reused`. Restarting the process with the same token fails identically.